**Experienced with Cloud Audit Logs, new to Claude on Google Cloud (Anthropic managed). What service name do I filter on, and how do I capture edits people make in the Claude Console?**

Filter on `claude.googleapis.com`. Cloud Audit Logs files the API activity for Claude Models on Google Cloud (Anthropic managed) in your project under that service, and the entries include only requests that pass through it.

That boundary is why the Claude Console needs a second tool. The Admin Activity logs show when someone opens the Claude Console, but they can miss whatever happens afterward. To record changes made there, turn on the Compliance API and read its Activity Feed. For API requests themselves, remember that most routes write to Data Access logs, which are off by default and have to be turned on for `claude.googleapis.com`.